**Claude asks to wait, but every job has already ended**

Once the wait tool is in `tools` on the Claude Messages API, a model such as `claude-opus-5-6` can call `wait` in any response, including one that comes when no async tool call is still running. Delaying the reply gains nothing here, since there is no work left to deliver a result. The application answers immediately with an ordinary `tool_result`. If that `user` message carries no late result for an earlier call and nothing remains running, the recommended text for its `content` is `No call is running.`